For TypeScript, the `/new-sdk-app` command in Anthropic's agent-sdk-dev plugin plans a Claude Agent SDK project starting from this initialization:

```bash
npm init -y
```

It then sets up `package.json` with type "module" and with scripts, one of which is a "typecheck" script. A `tsconfig.json` is created with proper settings for the SDK. The starter file is either `index.ts` or `src/index.ts`, and it contains a basic query example.